**One analyst session per ticker**

Dispatching one analyst session for each ticker is the job of a head-of-research agent in an Anthropic Code with Claude workshop on SEC filings. The dispatch goes through a custom tool, and the participant's server fulfils it. That head of research begins as a bare agent and is promoted by a versioned update. The desk is built on Claude Managed Agents behind a self-hosted Next.js console. The workshop, "The Research Desk", is in the `research-desk/` directory of `anthropics/cwc-workshops`.